**My understanding is that the security scan in the Opsera DevSecOps plugin goes beyond application code and also looks at containers and infrastructure definitions. Is that right?**

Yes. The listing for Opsera DevSecOps in the Claude plugin marketplace names four areas that its security scanning covers: SAST (static application security testing, which inspects code without running it), container security, infrastructure-as-code checks and secret detection. To start a scan, use the plugin's command:

```
/security-scan
```

It scans for vulnerabilities and secrets across your codebase, so containers and infrastructure-as-code fall within the same tool that handles static analysis and secret detection.